`read:plugins` and `write:plugins` are the Plugins API scopes for an Enterprise Admin API key. `read:plugins` lets a key read plugins and their settings and download plugin files. `write:plugins` lets a key upload plugins and versions, choose which version members are served, change installation settings, and delete plugins. Deletion extends to members' personal plugins.